A solar-lantern distributor is adding a troubleshooting chat for customers in Lagos, Nairobi and Dhaka. Its developer tested only in English and French and assumes that Yoruba, Swahili and Bengali will behave alike.

Those three languages show the largest gap to English in Claude's zero-shot Global-MMLU results, where each score is a percentage of the same model's English score:

| Model | Yoruba | Swahili | Bengali |
| --- | --- | --- | --- |
| Claude Fable 5.2 | 98.5% | 99.2% | 99.2% |
| Claude Opus 5.6 | 97.2% | 98.4% | 98.8% |
| Claude Sonnet 5.6 | 95.0% | 97.7% | 98.0% |
| Claude Haiku 5.5 | 87.0% | 94.0% | 95.4% |

The figures compare languages within a model and do not rank models; differences under about 1 percentage point are noise. All use adaptive thinking at the `max` effort level. The developer should test the chat directly in all three languages.